**Does order matter when swapping certificate authorities? MCP tunnel setup (Claude Enterprise) told us `the CA that you supply is not usable`, and I'd like to add a fresh one and clean up afterward.**

Order does matter. Begin with the rest of that message, which names the requirement that your CA (certificate authority) has to meet, and meet it. When meeting it takes a new CA, find out whether any install uses the one that setup refused. If none does, ask an Owner (or Primary Owner) to revoke the refused CA first, and add the new CA afterward. A tunnel holds at most two CAs, which is why the cleanup comes first. Revoking a CA that an install still uses makes that install's requests fail immediately.